**Redeploying the CloudFormation template doesn't restore access**

If Anthropic's access to your Amazon S3 bucket was removed through CloudFormation, a second deploy of the template is not a way back. Reach out to your Anthropic account team before choosing that bucket for any workspace on Enterprise Frontier Safeguards (EFS, in beta). The removal itself is a stack deletion, and it keeps both the bucket and its key. The stack to delete is listed in your deploy command as `anthropic-storage-<RoleDigest>`, or as `anthropic-storage-<organization ID>` when role names are fixed.